A call that names a tab in its `tab_id` input is attributed to that tab, while a call without that input is attributed to the active one. The Claude API's browser use tool (`browser_toolset_20260801`) states the outcome to Claude in a line such as `- Executed on tab_id: tab-1`. Below it comes `- Available tabs:` and entries like `• tab_id tab-1: "Documentation" (https://example.com/docs)`, which omit the `(current)` marker that `list_tabs` output uses. Together, under the heading `Tab Context:`, these lines form the Tab Context footer rendered from the `browser_state` block.